A developer maintaining an internal helpdesk bot re-enables the Send button after two seconds of silence, guessing that Claude has finished. The timer is unnecessary, because response streaming, which sends Claude's reply as a series of events, announces its own ending. Three event types close things out. ContentBlockStop means that the current content block (a unit of text, tool use, or other content) has been completed. MessageDelta means that the current message is complete. MessageStop marks the end of information about the current message and comes last in the sequence. Because ContentBlockStop refers only to a block, the message-level events are the ones that match her purpose. Her server, which calls Claude on Vertex AI through the Python SDK, receives these events when it passes `stream=True` to `client.messages.create` and iterates over the result.